**Fetching the next batch of spend limit increase requests**

Moving past the first batch of results from `GET /v1/organizations/spend_limit_increase_requests` in the Claude API works with a cursor. Read the `next_page` string from the response you already have and send it back on the following call. The cursor is opaque, so it is copied as received and not constructed by the client. The optional query parameter of List Spend Limit Increase Requests that carries it is `page`.

```
GET /v1/organizations/spend_limit_increase_requests?page=<next_page value>
```